**Job-post-builder intake: what info should I have ready?**

Ten fields. The role intake of the job-post-builder skill in Anthropic's Small Business plugin collects these:

1. Role title
2. Team and function
3. Key responsibilities
4. Must-have qualifications
5. Nice-to-have qualifications
6. Location and remote policy
7. Compensation range
8. Existing JD (job description) or template
9. Offer delivery preference
10. Interview process

The role title should be the exact one you want to post. Team and function means who the person reports to and works with. Location and remote policy is on-site, hybrid or fully remote, plus the location where it matters. Claude collects all of this in Phase 1, before research or writing starts.